Mei administers a Google Cloud project for a small robotics firm. She is adding two new developers and a nightly build job, and wonders what permission each needs before Claude Code will work for them.

The firm reaches Claude through Claude Models on Google Cloud (Anthropic managed), where Anthropic runs the Claude API and access goes through the project's IAM, Google Cloud's permission system. The role to grant is `roles/claude.user`, on that project.

It applies to each identity: every Google account and every service account that runs Claude Code must have it. Mei therefore grants `roles/claude.user` to both developers' Google accounts and to the service account behind the build job. Afterward, with Claude Code v2.1.307 or later configured for this provider, getting a reply to a test prompt confirms that the credentials and the role work.